**A helper that halts after a flagged message**

Aisha, a researcher, wants a say before her work moves to a different model. In Claude Code she set "Switch models when a message is flagged" to "Ask each time". Later she delegates a task to a subagent, a helper that works on a task for the main conversation. One of its messages is flagged, and the subagent ends its work instead of carrying on with another model.

That outcome follows from a change in Claude Code 2.1.318 (November 4, 2026). The release changed subagents to stop, not switch models, when "Switch models when a message is flagged" is set to "Ask each time".

The change was tied to that one value of the setting and to subagents. As long as Aisha stays on "Ask each time" with 2.1.318 or later, she should expect a flagged message to stop a subagent.